**Profile and hearts in a Claude data export**

A Claude data export includes the user's Claude profile, a list of the artifacts they added or asked to add to their profile or to Explore, and their hearts. Every heart in the export shows when the user gave it. The entry also carries the link to the artifact, but only if that artifact is still public.